Four freelancers write for the museum where Dele edits all public copy, and each one drifts from the house tone differently. He checks every article with a printed style sheet beside his keyboard, ticking off wording rules and looking for the museum's core messages.

Claude Cowork's Marketing plugin has a skill for this check, `/brand-review`. It reviews content against a brand's voice, style guide, and messaging pillars, meaning the core themes the brand wants to convey. Those are the same three things Dele compares by eye.

To use it, he adds the Marketing plugin, which holds skills for content and campaign work, and describes the review he wants, and the relevant skill runs. If his admin manages plugins, it may not be available to him yet. Writing new copy is the job of a different skill in the plugin, `/draft-content`.